A Covered Model is a Claude model that Anthropic has designated as warranting additional safeguards or other treatment. The designation rests on capability: the model represents a substantial step up from prior generations in areas such as software engineering, agentic workflows, scientific reasoning, or cybersecurity, and it creates elevated risk if misused. Claude Fable 5.2 and Claude Mythos 5.2 are two of the models that carry the designation.